**Some of our Claude Code API calls time out, and those error events have no `request_id`. Is there anything else to identify the failed call by?**

Try `client_request_id`. It's a client-generated UUID that Claude Code sends as the `x-client-request-id` request header and records on its `api_request` and `api_error` OpenTelemetry events. It pairs a request with its response, and it stays available for failures such as timeouts that never produced a server-assigned `request_id`.

Coverage has gaps. The attribute is present on first-party API connections. It's absent on third-party provider backends, on some background requests, and on retries through the non-streaming fallback, so your queries should tolerate a missing value.